**Q: I've always heard you need Claude Enterprise to keep your data out of model training and get the real security certifications. Is Team weaker there?**

It isn't. Claude Team and Claude Enterprise have the same default data handling. On both plans, Anthropic doesn't train on your organization's data by default, the default privacy is identical, and the security certifications are the same: SOC 2, ISO 27001 and ISO 42001.

One exception to the no-training default applies on either plan. A conversation that a staff member rates with thumbs-up or thumbs-down is submitted to Anthropic as feedback and may be used to improve Claude. Owners can switch that feedback setting on or off.